Valuations from a used-car marketplace's agent keep citing forum gossip. The team wants open web searching gone and page fetching confined to two price-guide sites. The agent runs in a self-hosted setup for production and with open network access for staging, and neither offers a host list that helps.

In Claude Managed Agents (beta), self-hosted environments and environments with `unrestricted` networking do not limit `web_search` or `web_fetch`. An environment's `allowed_hosts` reaches those tools only under `limited` networking. The controls that fit here are in the agent toolset, set per tool:

- `enabled: false` on `web_search` turns that tool off.
- `allowed_domains` on `web_fetch` restricts it to the two price guides.
- `blocked_domains` is the alternative when the goal is to exclude particular sites.

These toolset settings work in both environment types, self-hosted or not, so they cover production and staging alike.